Olu runs many research questions in parallel through an agent that searches the web. His transcripts show `too_many_requests` printed from the sandbox, so he raises the retry count on his Anthropic Python SDK client. Nothing changes.

What he is hitting is server-tool throttling in the Claude Messages API. Rate limits on server tools are separate from model token limits, and exhausting them yields a tool-result error inside the response. The API call itself returned HTTP 200. The SDK retries connection errors and 408, 409, 429 and ≥500 responses, so from its point of view this call succeeded, and `max_retries` has no effect on it.

Two remedies exist. On the client side, Olu can lower concurrency by running fewer questions at the same time. Alternatively, he can contact Anthropic support for higher tool rate limits.